A platform engineer at a property management firm maintains a month-end process that has grown messy. One tool exports the workbook, a colleague assembles the deck by hand, and someone else has to remember the written report. All three documents come from the same numbers.

The pattern that suits this is a pipeline of Claude Skills, in which several document Skills are chained in one automated workflow. The Claude Cookbook notebook "Claude Skills for financial applications" (October 15, 2025) calls this pattern essential for production systems that need to generate multiple related documents from the same data source. It notes that such a reporting suite would traditionally require multiple tools and manual coordination.

The engineer can follow the notebook's Python example: call Anthropic's `xlsx` Skill for the workbook, then `pptx` for the slides, then `pdf` for the report. It requires Anthropic SDK 2.0.0 or later.